**We run our own agent pipeline and don't want a data plugin deciding which calls to make. Does S&P - Deterministic Retrieval leave that control with us?**

Yes, according to its listing in the Claude marketplace. The listing states that the customer has full control over three things: orchestration, tool selection and execution. On the retrieval side, it says that S&P - Deterministic Retrieval works from defined parameters and structured queries, and that the results it returns from S&P Global data are fast, predictable and cited. Those descriptions of speed, predictability and citation are the listing's own claims about the Kensho-built plugin.